**`sandbox.enableWeakerNetworkIsolation` (deprecated)**

`sandbox.enableWeakerNetworkIsolation` is a Claude Code sandbox setting that was deprecated in version 2.1.359 (January 5, 2027). Its replacement is to put `com.apple.trustd.agent` in the `sandbox.network.allowMachLookup` setting. The old setting was not removed in that release: a value of `true` continued to work, and so did a `false` value set through managed settings.